**404 on turn two after a config change**

*Someone edited our model setting, and now follow-up requests on Claude message threads return 404. Expired threads? Should we just replay?*

Read the error body first. A request for a model that does not exist also returns 404, and that has nothing to do with a lost thread. On message threads (Claude API, beta), replay only when `error.details.error_code` is `thread_not_found`. Replaying means sending the full conversation, with `system` and `tools`, in a new `"thread": {"type": "create"}` request.

Even with that code, you can't conclude that the thread expired. The response never says which cause applies. Expiry, a previous turn the API didn't store, and a request from a different workspace all produce the same `thread_not_found`.